A team that adds signing in with Claude (beta) doesn't start from a separate error vocabulary. It can leave aside errors about billing, and it needs sign-in-specific responses for particular cases: a new sign-in after `invalid_grant` on a refresh, for example, and an alternative way to log in after `access_denied` on the redirect. The remaining errors are the OAuth protocol errors that sign-in has in common with Linked billing.